**Q: We're building a support assistant on Claude. Should the eval be general questions, or maybe just our hardest cases?**

Aim for a set that looks like your real traffic. An eval is a set of test inputs with a way to score Claude's outputs, and the Claude Cookbook recipe "Building evals" (March 3, 2024) gives two pieces of advice on what belongs in it. Make the eval specific to your task whenever possible, and let its distribution approximate the real-life distribution of questions and question difficulties.

For a support assistant, that means support questions rather than general ones, in roughly the mix your users send. If most real questions are routine and a small share are hard, the eval should have about that same balance. A set made only of the hardest cases wouldn't match the real spread of difficulty.